A team runs a website builder in which Claude emits HTML through a `write_page` tool. They want a live preview that fills in as the markup is written, and they worry that faster delivery means rewriting their event handler.

Fine-grained tool streaming on the Claude API sends tool input to the client as Claude generates it, unbuffered and unvalidated. Turning it on takes two steps: set `eager_input_streaming` to `true` on each user-defined tool that needs it, and enable streaming on the request. In a Python tool definition:

```python
{
    "name": "write_page",
    "description": "Write HTML to a page",
    "eager_input_streaming": True,
    "input_schema": {
        "type": "object",
        "properties": {"html": {"type": "string"}},
        "required": ["html"],
    },
}
```

The fragments come through the same Streaming messages events that standard tool use produces, so the team has no new event format to learn. The joined input may be invalid JSON, so their parse needs a guard.